Say a month of events has been captured, recording is then switched off, and later it is switched on again. The first month's events are still there, as the switch removes nothing that was already recorded, and new events are captured from the point of re-enabling. That is how the Compliance API behaves across an off period. Anything that went unrecorded in between stays unrecoverable.